A 2560x1600 screenshot passes a long-edge check of 2,576 pixels yet is still too large: `⌈width / 28⌉ × ⌈height / 28⌉` gives 92 × 58 = 5,336 visual tokens, above the maximum of 4,784. At 2560x1440 the same formula gives 92 × 52 = 4,784, exactly at the cap. Resize logic should test this token count, since the equivalent pixel figure of 3.75 megapixels is only approximate. These two limits apply on the Claude API to Claude Opus 4.7 and later models, among them all models that support `computer_toolset_20260801`.